**One declined prompt, two possible outcomes on Claude Fable 5.2**

Take a prompt that the safety classifiers on Claude Fable 5.2 decline. Sent plainly to `claude-fable-5-2`, it ends at that point, and the client receives HTTP 200 with `stop_reason: "refusal"`. Sent with a fallback configured, it is repeated by the API on the other model before the call finishes. The second outcome is never automatic, because the developer must opt in with a beta header (such as `anthropic-beta: server-side-fallback-2026-07-01`) plus the body parameter `fallbacks`.